The scripts README of the plugin-dev toolkit's hook-development skill gives five tips for Claude Code hook authors. Hooks should always be tested before deploying, to avoid breaking user workflows. Verbose mode (`-v`, an option of `test-hook.sh`) helps debug hook behavior. The linter's output should be checked for security and best-practice issues, and `hooks.json` should be validated after any changes. Finally, it advises creating different test inputs for various scenarios: safe operations, dangerous operations and edge cases.